**Drawing a live tree of subagents for a multiagent Managed Agents session from webhooks. What does each thread event mean?**

Three types matter:

- `session.thread_created`: the coordinator opened a new subagent thread, or the session's advisor is being consulted. Not every one of these is a new subagent node.
- `session.thread_idled`: a subagent thread is waiting for input, or it paused because the session reached its budget cap.
- `session.thread_terminated`: a child completed its work, or the thread was archived.

The idled and terminated types apply to child threads only. The root of your tree needs session-level events, and the primary thread's end arrives as `session.status_terminated`. Deliveries are unordered, so render from fetched state instead of arrival sequence.